**One key, two places, no shared shelf**

A genealogy site transcribes old letters with the Claude API. Its Claude Console organization has a workspace for European records and another for American records, and one Developer API key can call Claude in both. The developer uploads a handwriting guide as a file once and expects jobs in both workspaces to treat it as common property, since the key is the same.

The key's reach and the file's location are separate matters. A Developer API key calls Claude in one workspace or several, but each request to Claude runs in one workspace. The files and batches that a request creates stay in that workspace.

His upload ran in the European workspace, so the file remains there. To have the guide in the American workspace, he creates it with a request that runs in that workspace.